**WebSockets and Server-Sent Events for streamed Claude responses**

WebSockets and Server-Sent Events are the two channels a production application typically uses to pass Claude's streamed output from its server to its client application. The server receives text chunks from Claude and forwards each one immediately, so users see the response appear in real time. Meanwhile the complete conversation history is maintained on the server.